Tearing down the Chat SDK × Claude Managed Agents quickstart cannot be undone, and one side effect is that the agent's sessions stop appearing in the sidebar. Two resources are involved: the agent named by `CLAUDE_AGENT_ID` and the environment named by `CLAUDE_ENVIRONMENT_ID`. With a client from `@anthropic-ai/sdk`, each one is retired by its own `archive` call:

```js
const client = new (await import("@anthropic-ai/sdk")).default();
await client.beta.agents.archive(process.env.CLAUDE_AGENT_ID);
await client.beta.environments.archive(process.env.CLAUDE_ENVIRONMENT_ID);
```